**`MaxRetries`, `MaxWaitSeconds` and `Status` in the Claude C# SDK**

`MaxRetries = 10`, written in the object initializer of `AnthropicClient`, gives a C# client 10 retries. `MaxWaitSeconds = 600` configures `WaitTool20261101`, the wait tool that async tools on the Messages API require, and that object goes in a `List<ToolUnion>`. `Status` is the property of `ToolResultBlockParam` that takes `ToolResultBlockParamStatus.Running` for a call whose final result will be sent in a later message.

```csharp
AnthropicClient client = new() { MaxRetries = 10 };

// element of the List<ToolUnion>:
new WaitTool20261101 { MaxWaitSeconds = 600 }

// on a ToolResultBlockParam:
Status = ToolResultBlockParamStatus.Running
```